Anthropic's fsi-strip-profile skill (anthropics/financial-services repository) lists techniques for packing information into company profile slides: combine related facts in one bullet, always include numbers, add context, include YoY (year-over-year) changes and use percentages. Its example of added context is "EBITDA margin: 25% (vs. 18% industry avg)". If a quadrant looks sparse, the skill suggests adding segment breakdowns, geographic revenue splits, customer concentration, recent contract wins with dollar values, guidance versus consensus, or insider ownership %.